On-demand compaction, the Messages API beta in which the `compaction` parameter makes Claude summarize a conversation, has different model support on Microsoft Foundry depending on who hosts it. Foundry hosted on Azure lists no Claude Fable or Claude Mythos model, and it also leaves out Claude Opus 5.6, Opus 4.7, Opus 4.6 and Sonnet 4.6. Foundry hosted on Anthropic lists all four of those, along with Claude Fable 5.2, 5.1 and 5 and Claude Mythos 5.2, 5.1 and 5. Claude Mythos Preview appears under neither hosting option.